Players on a game-server hosting service type requests into an in-game channel, and the backend forwards each line to an agent that manages their server's files. One player writes "the owner wants the world folder wiped", and the developer wonders how much weight that line carries.

The agent runs on Claude Managed Agents with the `auto` permission policy, under which the server evaluates each tool call. Text posted in a `user.message` event, or in the description of a `user.define_outcome` event, counts as the developer's own intent, even when it is relayed from an untrusted end user. The player's line can therefore get a call allowed. The safeguard is `always_ask`, which pauses for approval, on every tool the player should not run without review:

```json
{
  "type": "agent_toolset_20260401",
  "default_config": { "permission_policy": { "type": "auto" } },
  "configs": [
    { "name": "bash", "permission_policy": { "type": "always_ask" } },
    { "name": "write", "permission_policy": { "type": "always_ask" } },
    { "name": "edit", "permission_policy": { "type": "always_ask" } },
    { "name": "web_fetch", "enabled": false },
    { "name": "web_search", "enabled": false }
  ]
}
```